Circuit-design review is hard, and a hardware firm's review assistant on the Claude API shows it. During a cost-cutting migration, the top new Claude tier in the grid missed the pre-registered quality floor at low effort, then at every higher effort level. The team is preparing to test smaller tiers anyway.

The result already answers the question. In a model × effort cost search, the staircase walk enters at the highest cost-plausible new-generation tier at low effort, and that entry doubles as a regime test. If the whole top row fails the floor, the eval sits at or above the models' capability frontier.

Upgrading is then a quality story, not a cost story. Lower tiers are presumed to fail at the same effort levels, so the team should stop searching for savings and say so in its report.